**I'm a developer paying for the Claude API with my own card, no contract or anything. Where does Anthropic get the billing address it uses for my taxes?**

It comes from your payment method. For self-serve Claude API customers, meaning accounts in usage tiers 1-4, the billing address is tied to the payment method on the account, and that address determines how taxes are calculated on your purchases. To change it, you update the payment method under Settings > Billing in the Claude Console. Customers on paid API contracts are handled differently, since they can edit the address directly. If you need an address other than your payment method's, contact Anthropic's Support team with documentation that verifies your primary business location.